A Zoom App learns where it is running, which client version the user has and which APIs that version lacks from a single response:

```javascript
// {
//   runningContext: 'inMeeting',
//   clientVersion: '5.x.x',
//   unsupportedApis: []  // APIs not supported in this client version
// }
```

This object comes back from the Zoom Apps SDK's initialization call, `await zoomSdk.config({ capabilities: [...], version: '0.16' })`. The Zoom plugin's zoom-apps-sdk skill says each Zoom App begins with that call and must name every API it intends to use in `capabilities`.